**Q: I want my agent to look at what OpenShell blocked recently. The denials endpoint gives back structured records that I'll need to parse, correct?**

Not quite. On NVIDIA OpenShell's sandbox-local policy API at `http://policy.local`, this call returns raw shorthand log lines:

```
GET /v1/denials?last=10
```

The lines are the most recent network/L7 denials that this sandbox has seen, with the newest first. Every line carries the timestamp, class, severity, action, host/port, binary and policy name, and lines for denied events add a short reason.

The OpenShell Policy Advisor guide from v0.1.2 says to read the lines directly, and that there is no need to parse them into structured fields.